In async Python code, a file upload to the Claude API needs no separate step to read the file asynchronously. Passing a `PathLike` instance is enough, because the Anthropic Python SDK's async client performs that read asynchronously on its own. The upload arguments also match the sync client's: a path, a `(filename, content, content_type)` tuple, or a `BinaryIO` object. The client class with this behavior is `AsyncAnthropic`:

```python
from pathlib import Path
from anthropic import AsyncAnthropic


async def upload(client: AsyncAnthropic) -> None:
    await client.files.upload(file=Path("/path/to/file"))
```